Files from an old release of self-hosted Claude Managed Agents can bring back two things during a rollback: an earlier signing key and access that the operator had removed. The signing key matters for workload authorization grants (beta), since whoever holds it can sign as any agent. Repeat the key change and the access removals in those files first, and start the old release afterwards.